When a radio station's playlist scheduler switched from Claude Opus 5 to Claude Opus 5.5, requests started failing. The code turns reasoning off for speed, compels the model to call a particular function, moves stored reasoning between chats and drives the broadcast software's screen.

Those habits hit the four breaking changes in Claude Opus 5.5:

- Thinking can't be disabled. Effort is the only control, and it defaults to `medium`, so the scheduler drops the disable setting and picks an effort level.
- Forced `tool_choice`, which obliges the model to use a tool, returns a 400 and has to be removed.
- Thinking blocks are tied to the model and the conversation that produced them, so they shouldn't be moved into other chats.
- Computer use needs the `computer_toolset_20260801` toolset.